Kenji, platform lead at an online retailer on Claude Enterprise, wants his engineers to start their Claude Code work on the same model. He also wants to offer them a model that the company currently has turned off, and he assumes he can arrange both in one place.

The two controls are separate. Claude Code's managed settings, the configuration that a platform or engineering lead usually writes to set which files, commands and network destinations Claude Code can reach, can also pin Claude Code's default model. That covers Kenji's first goal.

Which models are available to Claude Code is not decided there. Availability stays governed on the Models page in the Claude Enterprise organization settings. For his second goal, Kenji needs the model turned on for the organization on the Models page.